# Design note: programmatic tool calling for a yearly payout total

**Problem.** A Claude API agent must add up a year of insurance payouts. Its tool, `list_paid_claims`, returns 20 rows per page along with a `next_cursor` value that is needed to request the following page, so pages can't be requested ahead of time.

**Option A: direct tool calls.** In the standard loop the model is sampled after each round of calls. It asks for a page, application code fetches it, the rows enter the conversation, and the model asks for the next. A job with 20 sequential results means 20 such cycles, and every cycle includes its own time to first token, the delay before the model's response begins. All rows get read in full although the answer is a total.

**Option B: programmatic tool calling.** Claude writes one script that runs in a code execution container and makes every tool call. The model is not sampled while the script moves between calls, and its view of the data is limited to the script's printed output.

**What option B still costs.** Starting the container and writing the script form a fixed overhead. The tool calls themselves are not removed either: each call from the script still travels to application code and returns.

**Decision.** Option B fits this job. It has many calls and large results, which is where the technique pays off, and following a cursor is something code can do without the model looking at the rows.

**Where this decision doesn't carry over.** Agents that must read one result to choose their next call should keep direct calls. So should jobs that make a few calls with small results.